Dmitri is designing a spreadsheet export of group details for his Claude Enterprise organization and needs to choose column headings before he writes the parser.

His data comes from the Claude API's Get RBAC Group endpoint, `GET /v1/organizations/rbac_groups/{rbac_group_id}`, open to Claude Enterprise organizations only. It returns an `RBACGroup` object, and the documented example of a 200 response contains seven fields: `id`, `created_at`, `name`, `role_ids`, `source_type`, `type` and `updated_at`.

```json
{
  "id": "rbac_group_012rppKaSVsmTo6NqRDXQXNF",
  "created_at": "2024-10-30T23:58:27.427722Z",
  "name": "Engineering",
  "role_ids": [
    "rbac_role_016J8xVtKpDq3Wy9ZmN2hR4s"
  ],
  "source_type": "direct",
  "type": "rbac_group",
  "updated_at": "2024-10-30T23:58:27.427722Z"
}
```

Those seven names give Dmitri a starting set of columns. Six hold strings in this example, while `role_ids` holds an array, so that column needs room for a list.